A client service associate is printing a briefing for his senior partner and wants to find the list of published research pieces it drew on. He also wonders whether any working remarks from the lookup ended up in the pages.

The `/pre-meeting` skill of the Claude for Financial Advisors plugin gives each part of a research read a fixed destination. A research read is a subagent's lookup in a connected research platform such as Capital Group, and it returns Entries and Sources. The entries become the prep doc's research block. The Sources lines go in the Data Note, the doc's provenance block, under its **Sources and as-of** line, one line per piece and exactly as written. The read's `notes` are meant for Claude and stay out of the doc. The associate finds his list in the Data Note, and the `notes` are not in the printout.